ZDR, short for zero data retention, determines which APIs and features Access Transparency reaches: the two cover the same ones. Access Transparency is the Claude Platform feature that logs Anthropic employees' views of customer content to the Compliance API. To see what qualifies, consult the feature eligibility table in Anthropic's data retention guide, which marks the ZDR-eligible entries. The Files API, the Message Batches API and Anthropic-hosted stateful applications lie outside ZDR, so they get no records.